Re-explaining a research project to Claude, keeping up with new papers, and judging whether a new model helps are three problems that each get a practical answer in one course. A workspace holds Claude's knowledge of the research, an agent delivers a weekly report on new papers in the field, and a benchmark of five tasks measures a new model on the scientist's work. All three are built in AI Fluency for Scientists (beta) on Claude Academy.